An operations lead at a logistics company is estimating the work involved in running an agent's commands on company servers. Choosing a self-hosted sandbox in Claude Managed Agents (beta) means running a worker, the program that carries out the agent's bash and file tool calls, and owning what surrounds it.

The company operates the worker hosts, their hardening, and their network limits. It also looks after the environment key that the worker authenticates with; on Claude Platform on AWS and Claude Models on Google Cloud (Anthropic managed), the worker uses the platform's credentials instead. What the sandbox can reach follows the company's own network policy. Mounting files and GitHub repositories becomes the company's job, as does the sandbox lifecycle. In a cloud environment, Anthropic manages both of those, and the company operates nothing.